High usage of the Claude API can surface in a streamed Messages response as the message "Overloaded". What an application sees depends on how it connects. Through an Anthropic SDK, the stream is ended and an error goes to the code that was reading it; the event itself isn't delivered. A direct integration sees the raw server-sent `error` event, with error type `overloaded_error`, the counterpart of what would normally be an HTTP 529 without streaming.